A local Zoom recording counts as ready to upload or move only when two conditions hold, in the Windows Meeting SDK example of the partner-built Zoom plugin: the encoder `zTscoder.exe` was seen running earlier, and it is not running now. The first condition is remembered in `encoderHasStarted`, set whenever the process-lookup helper `IsProcessRunning` finds the encoder. The combined test then sets `encoderFinished`:

```cpp
if (encoderHasStarted && !IsProcessRunning(encoderProcess)) {
    encoderFinished = true;
    uploadRecording();
}
```

Both checks are made by the function `monitorEncoder()`.